Adding longer pauses and cutting the worker count did nothing for a translation agency's session report. The same 503 still appears, and the job now holds a connection pool open all afternoon waiting for it to pass.

Traffic isn't the cause. The Compliance API message "The local-sessions index cannot currently evaluate retention overrides for this page. Try again later." means that a retention or data-handling setting on one or more of the requested local sessions (sessions that run on users' machines) could not be evaluated yet. It depends on the data and settings of the organization that ran the session rather than on load, and it can persist for an extended period.

Don't keep the walk open. For a listing, restart later without `page`, or narrow the `created_at` window until the request succeeds and export the skipped range on a later run.